At a company that runs an online coding tutor on Claude for its customers, an admin is configuring safeguards and keeps getting stuck. A change was rejected, a control she expected isn't on screen, and a test request returned an error code. She has started a spreadsheet of guesses.

Her symptoms match the scope of the Enterprise Frontier Safeguards (EFS) troubleshooting guide for platforms, meaning companies that serve Claude to their own customers. EFS is in beta. The guide covers three kinds of problem: refused changes, missing controls, and error codes. It is at https://platform.claude.com/docs/en/manage-claude/enterprise-frontier-safeguards/platforms-troubleshooting.

One permission rule is worth checking too. If the company linked an internal organization, used for staff access to Claude, to the organization carrying customer traffic, only a person who is an admin of all the linked organizations can make changes in the Verification Portal.